A 25 percent markup over the base input price applies on Claude Platform when content such as tool definitions is stored for reuse by later requests. The extra cost is recovered early, on the second request that hits the cache, which is why a high-volume agent can reasonably cache its tool definitions from the start. The charge is for cache writes in prompt caching.